App requests in Zoom Marketplace can be read by user or by app, each with a different OAuth permission. The granular scopes reference in the Zoom plugin for Claude (anthropics/knowledge-work-plugins) gives `marketplace:read:list_user_app_requests`, or its `:admin` form, for one user's requests and `marketplace:read:app_request:admin` for one app's user requests. Changing an app's pre-approval setting needs `marketplace:write:app_pre_approve:admin`. Adding app allow requests for users needs `marketplace:write:app_request:admin`, and changing a request's status needs `marketplace:update:app_request:admin`.